The `/cwc-setup` command for the Agent Battle workshop (anthropics/cwc-workshops) ends with a "Don't" list that confines Claude to setup. Claude is told not to edit `my_agent.py` for the participant, not to suggest what belongs in `AGENT["system"]` because that is the workshop, and not to run `python3 my_agent.py` for them, handing off after `▸ ready` instead. It must also never echo the participant's `ANTHROPIC_API_KEY` value into the chat.